Giving an already published Claude Code plugin a new label doesn't require touching its identifier. Renaming the identifier is harmful: people who installed the plugin have it recorded under the old `name`, and they lose it after the change unless the marketplace file's `renames` map migrates them. Leave `name` as it is, for example `deploy-helper`. The label that users see comes from a separate field in `plugin.json`, which is the one to change: `displayName`.